**Turning a Claude API key off temporarily**

An API key can be switched off in a reversible way through the Claude API's Organization endpoints. The key stays off until someone enables it again. The request that switches it off ends in `/disable`:

```
POST /v1/organizations/api_keys/{api_key_id}/disable
```

Bringing the disabled key back into use takes a second request, which ends in `/enable`:

```
POST /v1/organizations/api_keys/{api_key_id}/enable
```

These operations are named Disable API Key and Enable API Key.